**Briefing: the Session Notes plugin for Claude Code**

Session Notes is a plugin on the Claude marketplace, listed at claude.com/marketplace/plugins/session-notes. It gives a person working in Claude Code a place to write things down. The listing describes it in one line: "A private notepad for each Claude Code session (/notes), saved as a plain file on your computer and never sent to Claude".

That description makes four separate points.

- **Scope.** The notepad belongs to a session, so each Claude Code session has its own.
- **Access.** The command for the notepad is `/notes`.
- **Storage.** Notes are saved as a plain file, and that file is kept on the user's computer.
- **Visibility.** According to the listing, the notes are never sent to Claude.

The storage and visibility points explain what "private" means for this plugin: the text is written to the user's own machine, and it is not passed to Claude.

Under the heading "What's included," which lists the parts that make up a plugin, the marketplace page for Session Notes has a single entry. That entry is the file `register.tsx`, and its component type is given as Hook. No other component appears alongside it. The page also carries an "Add to Claude" link, which opens in a new tab.